**Questions from a new user on a free Claude account**

*Why would I turn web search on at all?*
It extends Claude's knowledge with real-time data from the internet. When a choice depends on current facts, the added information helps you decide on better grounds. It works with supported models such as Fable 5.2 and Sonnet 4.6.

*Where is the switch?*
Click "+" in the lower left corner of the chat window and choose "Web search" in the dropdown. A checkmark means it is on. Choosing it again removes the checkmark and disables the feature, and you can re-enable it whenever you like. In the new Claude experience there is no toggle, and Claude searches when it helps.

*How do I know a search is happening?*
An indicator appears while Claude searches. After working through multiple sources, Claude replies conversationally with direct citations, source links for reading further, and relevant quotes when they are appropriate.

*Does searching count against my usage?*
Yes. Web search counts, and so does web fetch, the feature that retrieves a page from a URL you provide. Free users' limits reset every five hours.

*How do I make my capacity last?*
Save web search for queries where up-to-date information is essential, and disable it in conversations that need nothing current. Before handing Claude the URL of a long article, ask yourself whether you want the full analysis or only the key points.